`TryPickMessageStop` is a wrong name in Claude API C# SDK streaming code. `RawMessageStreamEvent`, the type of each event in a `client.Messages.CreateStreaming` stream, has no method called that. Its TryPick methods are named without the `Message` or `Raw` prefix, so the call to write is `TryPickStop`:

```csharp
if (streamEvent.TryPickStop(out var stop))
{
    // message stop event
}
```

A separate method, `TryPickContentBlockStop`, exists for the content block stop event.